Kwame teaches an evening web development class and wants to build a small recipe plugin for WordPress as a demonstration. He would like to begin from a boilerplate, but he expects to lose the first hour renaming things and setting up GitHub.

The new command of WP Repo Standard, a Claude marketplace plugin, handles that setup. It starts a new WordPress plugin from wordpress-plugin-boilerplate:

```
/wp-repo-standard:new
```

Its listing gives the steps. The command renames everything, resets the version to 1.0.0, creates the GitHub repo, applies the protected-main settings and pushes. Kwame's plugin would therefore begin at version 1.0.0 in its own GitHub repository, with the main branch protected.

This command is for fresh plugins. A student who already has a plugin or theme repo would use `/wp-repo-standard:adopt`, which brings existing work up to the same boilerplate's standard.